Wei runs a construction-bid analyzer with two workers: Claude Opus 4.5 for full bids and Claude Haiku 4.5 for quick line items. He wants both to reason, to keep reasoning between price lookups, and to have a dial for how hard they work.

Neither model supports adaptive thinking, so both use extended thinking: thinking type `"enabled"` with `budget_tokens`, a deprecated setting kept for earlier models. Both think between tool calls when the request sends the `interleaved-thinking-2025-05-14` beta.

The dial is where they differ. Claude Opus 4.5 accepts effort together with the thinking budget. Claude Haiku 4.5 doesn't support effort. Wei's shared request builder can send the budget and the beta to both models on the Claude API, but it should add effort only for Claude Opus 4.5.